The designer who built a museum's exhibition style guide in standalone Claude Design left the organization last spring. Curators still rely on it, and the IT coordinator worries that moving it to Claude will leave it with nobody in charge.

A design system moved from standalone Claude Design (claude.ai/design) to Claude keeps its owner and the people it's shared with. When the owner has left the organization, the Primary Owner becomes its owner. The curators it was shared with keep access, and the museum's Primary Owner takes it over.

An owner of the organization can bring it across by moving everything at once, before the standalone site closes on December 14, 2026. After that, nobody should delete the design system's artifact in Claude: when a design system's owner has left the organization, deleting the artifact means it can't be moved again.